**Q: What shape does `tokens.json` need for a Claude Desktop on 3P design system? An example would help.**

The documented example for Claude Desktop on third-party (3P) starts with `"version": 1` and has four sections. `color` contains `themes` and `tokens`, `type` contains `fonts`, `families`, and `groups` of `styles`, and `spacing` and `radius` each contain `tokens`. A token has a `name`, a `value`, and a `usage` note that says when to use it. Here is a shortened version:

```json
{
  "version": 1,
  "color": {
    "themes": [{ "id": "light", "name": "Light" }],
    "tokens": [
      { "name": "brand", "value": "#0b5fff", "usage": "Main buttons." }
    ]
  },
  "type": {
    "fonts": [
      { "family": "Acme Sans", "file": "fonts/AcmeSans-Regular.woff2", "weight": "400" }
    ],
    "families": { "sans": "\"Acme Sans\", Arial, sans-serif" },
    "groups": [
      {
        "name": "Text",
        "family": "sans",
        "styles": [
          { "name": "body", "fontSize": "16px", "lineHeight": "24px", "fontWeight": 400, "usage": "All other text." }
        ]
      }
    ]
  },
  "spacing": {
    "tokens": [{ "name": "space-1", "value": "8px", "usage": "Small gaps." }]
  },
  "radius": {
    "tokens": [{ "name": "radius-md", "value": "8px", "usage": "Cards." }]
  }
}
```

Keep this structure and use each name only once.